A backend developer's company has a Claude Team plan, and she has heard that it includes monthly credits for calling the API. She has clicked through the Claude app looking for a balance, found nothing, and now worries that her test scripts will show up on the company's subscription bill.

The monthly API credits are shown in the Claude Console. She opens the Console organization that is linked to the plan and goes to Settings > Billing. All credits appear there, each with its amount and expiry date, so she can plan her testing around when they lapse.

Her worry about the subscription bill is unfounded: API usage is never charged to the Claude plan. The Help Center has a separate article on monthly API credits for Max, Ultra, and Team plans.